**Q: I already use the QuickBooks connector in Claude. The new plugin is the same thing under another name, right?**

A: No, the plugin does more. The QuickBooks connector that existed before the December 8, 2026 launch covers reports, invoicing, and payroll lookups. The QuickBooks in Claude plugin, which Anthropic built in partnership with Intuit and launched on that date, adds read and write access to your general ledger. The general ledger is the master record of a business's transactions, so with the plugin Claude can both look at that record and make changes to it. Those changes are saved after you review and approve them, and the actions you take with the plugin are recorded in QuickBooks.